**Q: How do I start a scan with the Claude Security plugin?**

There are three steps. Install the Claude Security plugin in Claude Code, then run its command in your session:

```
/claude-security
```

After that, choose one of three options. Scan Codebase analyzes the whole repository. Scan Changes applies the same analysis to a pull request, a single commit, or the changes on a branch. Suggest Patches takes confirmed findings and turns them into patches. The first two options look for vulnerabilities, and the third produces fixes for what has been confirmed. The plugin is in beta.